Podcast producers use a small tool that turns hours of notes into full episode scripts. It calls Claude Mythos 5 on Amazon Bedrock, and the longest scripts end mid-sentence at the length limit. The developer wants the remainder of the same script.

Resumable Messages fit: one assistant turn can span several requests, because the API can pause a long response and return a resumption token for a later request to continue it. On Amazon Bedrock the feature is in beta for the Messages API with these models:

- Claude Fable 5.1, Claude Fable 5
- Claude Mythos 5.1, Claude Mythos 5
- Claude Opus 5.5, Claude Opus 5, Claude Opus 4.8
- Claude Sonnet 5.5, Claude Sonnet 5
- Claude Haiku 5.5

Claude Mythos 5 is on that list, so the script tool qualifies. The feature is not available in AWS GovCloud. Requests send `resumption-2026-10-08` in the `anthropic-beta` header.